**Q: I'm new to all this and much prefer a desktop app to a terminal. My company pays for Claude Platform on AWS. Am I stuck with the command line if I want to code with it?**

You aren't. Claude Platform on AWS, which is the Claude API operated by Anthropic with AWS authentication, IAM access control and AWS Marketplace billing, can also be used in the **Code** tab of the Claude Desktop app. That route has its own setup: a deployment of Claude Desktop on 3P with Claude Platform on AWS. If someone else manages software at your company, ask for that deployment by name, since it is the path that connects the desktop app's **Code** tab to Claude Platform on AWS.